A publisher's lawyer gets a demand from a person named in an old article to erase everything about him. Before acting, she wants to know whether there are recognized grounds for keeping some of it. The compliance-check skill in Anthropic's Legal Productivity Plugin says to check for exemptions before fulfilling a data subject request, a person's request about their own personal data. It lists five that are common across regulations: establishing or defending legal claims; legal obligations requiring retention; public interest or official authority; freedom of expression and information, which applies to erasure requests; and archiving in the public interest or scientific/historical research. If one applies, the skill's response process says to document the basis. Whether one applies to her case is for qualified legal professionals, as the skill does not provide legal advice.